Plugins and plugin marketplaces gained support outside beta in version 1.21.0 of the Anthropic TypeScript SDK (2026-12-14). The beta plugins methods stopped sending the `ce-plugins-2026-09-01` beta header, because the API no longer needs it. One beta method was renamed too: the one that writes a plugin's installation setting changed from `set` to `update`, the name it has outside beta.